# Troubleshooting: Claude still seems active on phones after a Mobile app restriction

**Symptom.** An owner on a Claude Team or Enterprise plan selected Block unmanaged apps or Block all mobile apps under Organization settings > Capabilities > Claude mobile apps, yet members report Claude activity on their phones.

**The change is recent.** It can take up to 15 minutes to take effect, and items that were already open can last longer.

**Notifications arrive.** Push notifications may keep coming, including short previews of Claude's responses and iOS Live Activities.

**Voice features respond.** A voice call that was already open continues until it ends, for up to about an hour. In Claude Duet's mobile apps, dictation, read aloud, and new voice calls may still work. In Claude for iOS and Claude for Android, dictation and read aloud may occasionally work.

**A Claude Code or Cowork screen keeps updating.** Screens that were already open can do this. Most stop within an hour, but an open Claude Code session has no time limit on some older app versions.

**Content opens in Claude for iOS.** With Block unmanaged apps, some web content inside the app, such as artifacts, may still open. On older versions, files and images already on screen may open too.

**The member is using a browser.** This is expected. The setting doesn't affect Claude on the web, including a phone's browser, or Claude Desktop.

**None of these fit.** Mobile app restriction is a policy control for official Claude apps. It isn't designed to stop a modified app or a custom client, and it may briefly not apply during a service disruption. For stronger controls, use it with SSO, IP allowlisting (public beta, Enterprise plans), and device management.